# Decision guide: retention and Compliance API posture for Claude Enterprise

A Claude Enterprise rollout has to settle two linked questions: what retention window to set (how long conversation content is kept before deletion), and whether the Compliance API is on and routed to a reviewer. The Compliance API is the record that carries conversation content and audit log events. For Claude chat it is generally available on Enterprise plans, excluding Public Sector organizations.

**Do you have a data-governance policy for this class of content, and a security or compliance review that a named reviewer already runs?** Take the default. Set retention to whatever the policy already says, turn the Compliance API on, and route it to that existing review.

**Do you handle regulated data?** The Compliance API then moves from optional to expected. The window is typically set organization-wide against regulatory and contractual obligations and not against the general data policy. The risk owner makes that call, and the whole organization gets the regulated group's number.

**Is there no review process, and none planned?** Leave the Compliance API off for now and write down the condition that will turn it on. The cost is a gap: until it is on, questions about that period have no content record to draw on.

**Must part of the company's data be fully separated from the rest?** None of the three choices above covers this. Full separation is not a retention setting. It belongs to a different decision, whether to set up a separate organization, and should be sent back there.

Whether the Compliance API satisfies a particular legal or regulatory requirement is for the company's legal and compliance owners to decide.